`tool_result_max_bytes`, along with `tool_use_input_max_bytes`, is a truncation parameter for session transcripts in the Claude Platform Compliance API. Both are accepted on the local and the remote transcript endpoints:

```text
GET /v1/compliance/apps/sessions/local/{session_id}/messages
GET /v1/compliance/apps/sessions/remote/{session_id}/messages
```

Each takes a positive byte count, or `-1` for the server maximum. A value outside those two options, such as `0`, returns a 400 `invalid_request_error`.